Serious civil matters in all 50 US states are the stated coverage of a set of three jurisdiction-aware tools available through the Claude marketplace. One assesses a case at intake (`case_intake_assessment`), one calculates procedural deadlines (`deadline_calculator`), and one guides users who are mid-litigation (`next_step_guidance`). Together they make up the tool list of Courtroom5, a plugin that can be added to Claude.